Citations and fact-checking mechanisms reduce hallucination in a Claude customer support chatbot by grounding its responses in the information that you provided. A related guardrail, cross-checking information, verifies that what the agent says aligns with your company's policies and with known facts. Both belong among the guardrails to strengthen when deploying the chatbot.